`client.Beta.MemoryStores.Delete` and `client.Beta.MemoryStores.Archive` are distinct beta methods in the Anthropic Go SDK, and each acts on the memory store named by the `memoryStoreID` string. `Delete` sends DELETE /v1/memory_stores/{memory_store_id} and returns `*anthropic.BetaManagedAgentsDeletedMemoryStore`. `Archive` sends POST /v1/memory_stores/{memory_store_id}/archive and returns `*anthropic.BetaManagedAgentsMemoryStore`. Each has a params struct of its own as the third argument.

```go
client.Beta.MemoryStores.Delete(ctx context.Context, memoryStoreID string, body anthropic.BetaMemoryStoreDeleteParams) (*anthropic.BetaManagedAgentsDeletedMemoryStore, error)

client.Beta.MemoryStores.Archive(ctx context.Context, memoryStoreID string, body anthropic.BetaMemoryStoreArchiveParams) (*anthropic.BetaManagedAgentsMemoryStore, error)
```